Before picking a cloud for a car-rental damage-claims agent, a platform lead asks which option means the least configuration work each time a new Claude model ships.

For a self-hosted Claude Managed Agents server, the answer follows the `inference.provider` setting, which has five values. With `anthropic` (the Claude API, the default) and `bedrock` (Amazon Bedrock), a model newer than the server's release usually works with no settings change, because the server looks it up in the provider's model list. That holds only while the server finds the model; if it hasn't, saving an agent fails with `model is not supported`.

The remaining three need an edit and a server restart. `vertex` (Claude Models on Google Cloud (Google managed)) and `foundry` (Microsoft Foundry) need the newer model in `model_id_overrides`, while `gateway`, a model gateway that you run, needs it in `model_map`.